Kofi builds integrations, and his services place secrets in URLs in several ways: one in the path of a webhook address, one inside a `redirect` parameter that holds another URL, and one as `apikey` without an underscore. He has listed `api_key` for masking and assumes he is covered.

Query redaction in the self-hosted Agent Proxy, set with `SELF_HOSTED_AGENT_PROXY_REDACT_QUERY_KEYS`, is best effort. It applies to the parameter names that are listed, so a secret elsewhere in the URL still reaches Anthropic's check. All three of Kofi's cases slip through: a secret in the path, a secret inside another parameter's value, and a secret under a differently spelled name.

He can close the spelling gap by listing each spelling his tools send, for example `api_key,apikey`. The path can't be redacted by this setting. Where he can, he should keep secrets out of URLs.